**Q: What is `ANTHROPIC_DEFAULT_HAIKU_MODEL` for in a commerce-agents deployment, and is it something the repo itself defines?**

It is not defined by the repository. Like the other platform environment variables used with the Agent SDK runtimes, it belongs to Claude Code, and Claude Code's documentation is the reference for it. It matters in commerce-agents because `claude-agent-sdk` starts the Claude Code CLI, and that CLI makes small-model calls. The commerce-agents deployment guide says to set `ANTHROPIC_DEFAULT_HAIKU_MODEL` when your platform needs its own model id for those small-model calls.